"The restaurant group pays, but can Anthropic still tell which chef asked?" A developer of a menu-costing app wonders this and is about to paste each chef's email address into the request.

With Linked billing, a beta on the Claude API that bills a customer's Claude organization, a customer-paid request names the customer's linked user profile. The individual goes in a separate field, `metadata.user_id`, as an opaque ID. Names, email addresses and phone numbers must never go there.

This Python SDK request uses Claude Opus 5.6:

```python
client = anthropic.Anthropic()

message = client.beta.messages.create(
    model="claude-opus-5-6",
    max_tokens=1024,
    messages=[{"role": "user", "content": "Cost this recipe"}],
    betas=["user-profiles-billing-2026-10-01"],
    user_profile_id="uprof_01HV9Z",
    billing_policy={"type": "billing_policy", "bill_to": "user_profile"},
    metadata={"user_id": "p-7f3a91"},
)
```

Here `uprof_01HV9Z` is the restaurant group's profile and `p-7f3a91` stands for the chef. The beta header is required because the request sends `billing_policy`.